**claude.ai-only tasks for Claude Tag**

claude.ai remains the place for several Claude Tag tasks, even with the Claude Tag API (beta, Claude Enterprise organizations only) managing Claude Tag in Slack. They include:

* Connecting or disconnecting a Slack workspace or Enterprise Grid
* Changing the organization's Slack defaults, on the **Slack** page in Claude Tag settings
* Deleting a Claude Tag Bundle
* Managing Claude Tag spend limits
* Changing any Claude Tag setting outside the six that the API covers

The list isn't exhaustive.